Before a convention existed, a `skill://` URI could be interpreted differently from one Model Context Protocol (MCP) implementation to the next. Several independent projects had devised their own structures for addressing Agent Skills, and they disagreed on how the authority, the path, and sub-resource addressing worked. That inconsistency was part of the reason for the Skills Extension, SEP-2640, which was created on 2026-04-23, reached Final status, and is preserved as a record of the accepted design.